# Questions a reviewer asks about an NCR record

These answers follow the contract for the nonconformance report (NCR) in Anthropic's claude-for-manufacturing plugin, where `ncr-writeup` produces the report and `root-cause-capa` receives it.

**Which identification fields must be present?**
The contract requires `contract_version`, `ncr_ref`, `site`, `part_number` / `part_number_verbatim`, `found_by`, `found_at` and `disposition_pending`. A zone accompanies the `found_at` timestamp.

**What does `disposition_pending` mean?**
It is a boolean that remains true until a disposition is decided elsewhere.

**Which identification fields may be null?**
Those marked "Degrades" may be null. They are `part_revision`, the revision that the part was found against; `production_wo` / `production_wo_verbatim`; `lot_number` / `lot_number_verbatim`, which drives traceability scope; and `operation`, the routing step where the problem was found.

**Why is there no field called `work_order`?**
A maintenance work order is a different record from a production work order. The contract therefore uses `production_wo` and states that the field is never named `work_order`.

**Is a suspect quantity enough without an explanation?**
No. Alongside `qty_suspect`, the number of parts in scope, the contract requires `scope_reasoning`, which says why this scope applies and not a narrower one. Its rule is that "The reasoning is shown, never just the number."

**Why does the receiving skill need that reasoning?**
Deciding whether a cause is a one-off or run-wide is an explicit judgment, made with a stated assumption. A single-part cause and a run-wide cause point at different root causes, so `root-cause-capa` needs to see which judgment was made.